**I mostly use Incognito chats in Claude. Why won't Claude Science do any analysis in them?**

Claude can't create files or run code in an Incognito chat. If Claude is answering without the Claude Science plugins, start a new chat that isn't Incognito and ask your question there.

Use the same remedy when Claude tells you that some of Claude Science isn't available in the chat you're in: open a new, non-Incognito chat. Claude Science is a beta feature that needs a paid Claude plan.